**Finance noticed that our Claude Workspace ended a little above its spend limit after a big batch run. Is the limit broken?**

It isn't broken; this is known behavior of the Message Batches API. Batches run with high throughput and concurrent processing, with many Messages API requests being handled at the same time. As a result, they might go slightly over the spend limit configured for your Workspace in the Claude Console. The overshoot is a possibility rather than a certainty, and it is described as slight, with no exact amount attached. If a budget figure must not be crossed, don't treat the Workspace spend limit as an exact stopping point for batch jobs, and leave some room below that figure.